**Why does every Agent Skills example include `code_execution`? Can I trim it?**

*I like lean requests, and my users never ask Claude to run code.*

Leave it in. Agent Skills run inside the code execution environment, which makes the code execution tool a prerequisite no matter what the user asks for. On the Claude Messages API, the tool goes in the `tools` array, separate from the `container` parameter that names the Skills:

```python
tools=[{"type": "code_execution_20250825", "name": "code_execution"}]
```

That dependency also constrains model choice: pick a model that is listed in the code execution tool's API support section. Both kinds of Skill carry the requirement, the pre-built ones from Anthropic and the custom ones that you upload.